The Claude Max plan is a paid subscription meant for individual consumers. One person signs up for it at claude.ai, or upgrades to it from a free or Pro account, and pays for it as a personal subscription. Someone who belongs to an organization and wants to use Claude together with a team should look at the Team and Enterprise plans instead.